A translation agency's directory stamps "kept private by its author" on any employee-built Claude plugin for which no recipients come back. The developer wants to be sure the label is right, and also wonders why some plugins give an error instead.

The directory calls `GET /v1/organizations/plugins/{plugin_id}/shares` in the Plugins API (Claude Enterprise organizations only, Enterprise Admin API key with `read:plugins`). Three outcomes need separate handling:

- A member-owned plugin that its owner has not shared returns an empty list.
- An organization-owned plugin returns `404`, because shares exist only on member-owned plugins. Its access is held in installation settings.
- An empty page is the whole list only if its `next_page` is `null`.

The label is therefore safe only when `data` is empty and `next_page` is `null`. With any other `next_page` value, the directory has to keep paging before it decides.